**Q: Set a plugin to `false` in `~/.claude/settings.json`. Claude Code still loads it. Why?**

A `true` in a higher-precedence source is overriding your user setting. Claude Code tells you which one: check the plugin's row in `claude plugin list` or in `/plugin`, where you'll see a message such as:

```
Disabled in ~/.claude/settings.json but still loads — project settings enable it, which overrides your user setting
```

The message names the overriding source as `project` (`.claude/settings.json`), `project, gitignored` (`.claude/settings.local.json`), `cli flag`, or `managed`. When project settings are the cause, set the id to `false` in `.claude/settings.local.json`. A `true` in managed settings can't be overridden by any other source.